A help desk lead named Oksana has several new Windows machines where the security sensor never installs in Claude's virtual machine (VM). Her instinct is to call the sensor's vendor about a broken script.

The failed EDR (endpoint detection and response) install event from Claude Desktop shows `edr_outcome_kind` set to `refused_host`. That means Claude Desktop or its Windows VM service declined, and the script didn't run. She should check her device management settings and the package's location. Common values of `edr_outcome_reason` are `not_machine_managed`, `config_invalid`, `vendor_not_named`, `path_unresolvable`, `path_unreadable`, `path_bad_size` and `flag_state_unknown`.

The last one means the app couldn't recently check Anthropic's switch for the integration. It doesn't occur in a fully third-party deployment, which has no such switch.